A systems programmer keeps his cargo files in `tools\cargo` under his Windows profile, a place the sandbox does not know about, and wants every session to read it.

Anthropic Sandbox Runtime (Windows alpha) lets him add a directory to the profile read grant. He can pass `profileInclude: ['tools\\cargo']` to the install, give `include: [...]` to `grantWindowsProfileRead()`, or use the command line, where the flag repeats and takes an absolute or profile-relative path:

```bash
srt-win profile grant --include tools\cargo
```

Additions appear as `extraInclusions` in the grant's status and survive later runs that do not mention them. To reset them, he passes `replaceInclusions: true` (`--replace-includes`), which makes the list he gives the entire added list. Built-in entries cannot be removed by any of these.